Plugins that Claude Code auto-loads from `.claude/skills/` don't come from a marketplace, yet the name Claude Code uses for them has an entry form in the marketplace policy lists. An administrator editing `strictKnownMarketplaces` or `blockedMarketplaces` writes it as `{"source": "skills-dir"}`. Outside policy lists, `skills-dir` isn't a valid `source` value.